Entries cut from the end of an `audit.jsonl` session audit log in Claude Desktop on third-party (3P) can't be detected from the log's hashes, and the app itself never verifies those hashes. Each signed entry carries an HMAC, a keyed hash, that links it to the signed entries preceding it. Signing happens only for a session that has a signing key, and otherwise the entries go unsigned. The key is stored next to the log in a file named `.audit-key`.